A developer studying how a plant assistant interviews its users opens the interview reference and finds only a short pointer where the document intake rules should be. She wants to know where the details live and how the numbering lines up.

In the `onboarding` skill of the Claude for Manufacturing plugin, the interview's group numbers match the step numbers in `SKILL.md`, so group 2 is Step 2. Three topics have files of their own:

- The document drop (group 2) is in `document-intake.md`, which holds the exact list, the skip tags for what a live connector covers, classification before deep reading, and the guardrails on mined values.
- Time configuration (group 4) is in `time-config.md`.
- Connector options (Step 12) are in `connector-options.md`.

The plugin is a reference implementation in the `anthropics/claude-plugins-official` repository and is not actively maintained or monitored.